`weekly-report.sh` is the bash script template that the claude-code-monitoring-guide repository suggests for weekly automated Claude Code reports. It queries Prometheus with `curl -s` at `http://localhost:9090/api/v1/query`, pipes the response through `jq` into the variable `METRICS`, and inserts `$METRICS` into a `claude -p` prompt that uses the Linear MCP integration.

```bash
#!/bin/bash
# weekly-report.sh

# Gather metrics from Prometheus
METRICS=$(curl -s "http://localhost:9090/api/v1/query?query=..." | jq '...')

# Generate report
claude -p "Using the Linear MCP, analyze our team's velocity... $METRICS ..."
```

The Prometheus query and the `jq` filter appear only as `...` placeholders.